On a freshly issued laptop, a mobile engineer named Tomasz copies a command from a colleague to pull in the company's internal Claude Code plugin catalog from GitHub Enterprise Server (GHES). It worked for the colleague but is rejected on his machine:

```bash
/plugin marketplace add git@github.example.com:platform/claude-plugins.git
```

The difference is host trust. An SSH URL for a GHES plugin marketplace works only when the machine already trusts the GHES host. Claude Code runs git non-interactively and rejects SSH connections to any host missing from the machine's `known_hosts` file, and the new laptop has no entry yet.

Tomasz can avoid that requirement by using an HTTPS URL together with a git credential helper:

```bash
/plugin marketplace add https://github.example.com/platform/claude-plugins.git
```

GHES support applies to Team and Enterprise plans.